Staff at a museum watch an activity feed while an agent catalogues thousands of scanned specimen labels. The feed shows only what the agent says, and for long stretches it stays empty even though work is clearly happening.

The feed is built on `agent.message` events from a Claude Managed Agents session with async tools (beta header `managed-agents-2026-04-01`). In such a session, text that the agent writes in the same response as a script or a wait might have no `agent.message` event, so some of its commentary never reaches the client.

A "Request update" button helps. It sends a `user.message` event that asks for a report, such as "Tell me how many labels are catalogued so far." Asking makes a report more likely while scripts are open. It isn't a guarantee, so the feed should tolerate silence.